**Why Anthropic's inbound prospects used to wait days**

Tens of thousands of inbound requests a month were more than Anthropic's business development reps (BDRs) could handle, Carl Johnson wrote on September 30, 2026. Buyers asking about plan cost, seat minimums or HIPAA contract requirements sometimes waited multiple days, even though the answers were in Anthropic's documentation and support articles. The workflow behind this backlog passed each lead from a form to a BDR for qualification and then to an account executive. That was the old Contact Sales process, which Johnson, an Anthropic sales development leader, described as having broken before the team built its Claude-powered buying agent.